A developer at a drone-mapping startup writes an integration test that performs five admin actions and expects five notifications. Only one shows up, and she suspects dropped deliveries.

With Claude Managed Agents webhooks (beta), several actions are silent by design:

- `agent.updated` fires when a new version of the agent is published. An update that creates no new version does not trigger it.
- `environment.updated` requires at least one changed field, so a no-op update emits nothing.
- Archiving an environment that is already archived emits no second `environment.archived`.
- An environment's work items emit no webhook events.

Her fifth action, deleting the already-archived environment, does emit `environment.deleted`. That event is final, since no object is left to fetch. The test should assert silence for the first four actions and exactly that event for the last.